**Does Claude give any warning in Slack before we run out of Claude Tag spend, or does it just stop?**

It can warn you. Before a Claude Tag spend limit is reached, Claude can post a heads-up, and its opening words tell you which limit is getting close. For the organization limit, the notice starts:

> Heads up — your organization has used *N*% of its monthly Claude Tag spend limit.

For a limit set on a single channel, it starts:

> Heads up — this channel has used *N*% of its monthly Claude Tag spend limit.

*N* stands for the percentage used. The wording is useful because the later message, "You've reached a Claude Tag spend limit," reads the same for organization and channel limits.